**Catching a bad answer before it leaves the form**

A hotel booking server asks for a room type, and a tester types "penthouse" into the chat app that Sofia is building. Her app forwards whatever was typed, although the server offered only three options.

The question is a form mode elicitation, the Model Context Protocol (MCP) mechanism in which a server asks the client to collect structured data from the user. MCP clients validate responses against the server's schema before returning them. In protocol version `2026-07-28`, that schema arrives as `requestedSchema`, which here contains:

```json
"properties": {
  "confirmBooking": { "type": "boolean" },
  "roomType": {
    "type": "string",
    "enum": ["sea view", "city view", "garden view"]
  }
},
"required": ["confirmBooking"]
```

Sofia's client should check the answers before retrying the call with `inputResponses`. "Penthouse" fails because it isn't in the `enum`, and an answer without `confirmBooking` fails because that field is required. A dropdown for `roomType` keeps users to the listed values.